Before her first try, Hana, a founder who does her own product planning for a language-tutoring startup, wants to know what the session will look like from start to finish.

The roadmap-update skill in Anthropic's Product Management plugin gives Claude a workflow of four steps. First, it understands the current state, either by pulling items from a connected project tracker or by asking Hana to describe, paste or upload her roadmap. Second, it determines the operation by asking what she wants to do, such as adding an item or moving a timeline. Third, it generates a roadmap summary covering a status overview, the items, risks and dependencies, and, for an existing roadmap, what changed. Fourth, it follows up, offering to format the result for a specific audience or draft communication about the changes. She starts the sequence with `/roadmap-update`.